**Quality guidelines, process steps, or both as a framework**

Quality guidelines (qualities that the output should have) and process steps (steps for the model to follow) each give Claude a clear framework to work within, and so does a combination of the two. Claude Academy's Claude with Amazon Bedrock course identifies this as the key benefit of being specific in a prompt: it helps produce consistent, high-quality results where the outcome would otherwise be left to chance.